Priya is writing a desktop assistant that connects to a protected MCP server over HTTP. She has found the authorization server and wants to send the user straight to the login page, but she has nothing to put in the field that identifies her app.

The Model Context Protocol authorization specification (version 2026-07-28) says an MCP client MUST obtain a client ID before it starts the authorization flow. There are three ways to get one: Client ID Metadata Documents, pre-registration, and Dynamic Client Registration. With the first, her app's ID is an HTTPS URL that points to a JSON description of the client. With the second, she uses an ID that was set up beforehand. The third is deprecated and is kept only for backwards compatibility with authorization servers that do not support Client ID Metadata Documents.